**Q: Exit 2 always stops the action and tells Claude why, right?**

Not always; the result depends on the event. In a Claude Code hook, exit code 2 is the signal to block, and you write the reason to stderr. Where that reason goes varies. Claude may receive it as feedback so that it can adjust, as with a blocked `PreToolUse` call. On other events the user sees it. On some, such as `ConfigChange` and `Elicitation`, no message appears at all.

There are also events that can't be blocked. `SessionStart`, which fires when a session begins or resumes, is one of them: exiting 2 shows the stderr text to the user, and execution continues.